A platform engineer wants every service in her company to follow one new convention, but the change breaks existing code and few colleagues know the underlying technology deeply. The project has been shelved as too expensive, and she is looking for a precedent.

Anthropic's case study on Spotify describes one. Spotify ran a tech standardization effort enforcing explicit context propagation for all Java gRPC services throughout the company. It was a complex, breaking change that in many cases would take several hours and deep gRPC knowledge to implement per service.

Using Spotify's background coding agent, built on the Claude Agent SDK, Claude automated a majority of the implementation, and engineers only had to review. The case study offers this as an example of platform teams starting to take on projects that were previously too costly and complex.